`SELF_HOSTED_RUNNER_SKIP_AGENT_PROXY_CHECK` is a setting on a Claude Code self-hosted runner that is pointed at the self-hosted Agent Proxy (public beta). Sessions on such a runner reach allowed hosts through the proxy, and they normally don't start while the proxy is stopped. A runner that sets the value to `1` is the exception to that startup behavior:

```
SELF_HOSTED_RUNNER_SKIP_AGENT_PROXY_CHECK=1
```